A retry loop is explained as attempts × timeout, a download or clone in bytes, and service time in requests/s or ms per request: each mechanism is given in its layer's own units, for every problem and for the largest category of time. Blaming infra requires at least one comparison sample and a statement of whether the issue is fleet-wide or limited to this subject. Calling something stuck requires a declared threshold, meaning the layer's own source shows no progress for far longer than a typical step. The claude-tag-oncall time chart imposes these conditions on its verdict.